Switching platforms does not get a developer out of beta when building autonomous agents with Claude. Whether the work goes through Amazon Bedrock, Claude Models on Google Cloud (Anthropic managed), Claude Platform on AWS or the Claude API directly, the status is beta. All four do support the feature in question, which is called Claude Managed Agents.